# Runbook: client-side compaction with preserved thinking

Use this runbook when your own code shortens Claude API conversations that replay `thinking` blocks. Each block's `signature` records the conversation before it, and the prefix check fails the block once that conversation changes.

**What to expect.** Keep-tail and background compaction have no append-only client-side form unless you use on-demand compaction, the `compact-2026-09-04` beta. Rewriting your scheme is not required. Measure the one you have, choose `"error"` or `"drop_block"`, and record the decision.

**At compaction time.** After your code summarizes or cuts older turns, do one of two things: remove the thinking from the turns you kept, or send the setting below with the beta `thinking-binding-controls-2026-08-01`. The fragment omits the rest of the request.

```json
{"thinking": {"block_binding": {"prefix_mismatch_behavior": "drop_block"}}}
```

**What a drop costs.** Requests keep succeeding, though the edit remains. Cached prompt content is invalidated starting at the first dropped block. The Claude model handling the request can use extra output tokens to work out reasoning it has lost access to, and a history that changes each turn can incur this each turn. Quality and latency can be affected.

**If a request gets the 400.** Do not send the same body again. Make one retry with the beta header and `"drop_block"`, and persist that choice with the session so that it applies to later requests and survives a restart.

**If a saved session fails every time.** The edit is stored in the session. Applying `"drop_block"` or stripping the invalid thinking restores it, and new thinking holds as long as the history before it does not change again. Track down the edit anyway, to keep new sessions clear of it.